**Q: Does an effort level I set on a message survive compaction?**

Not if that message was summarized. In Claude API on-demand compaction (beta `compact-2026-09-04`), a `compaction` block replaces the summarized messages, and a per-message effort level set inside them is not carried over.

Until a later message sets a level, turns run at the request's top-level `output_config.effort`. If you don't set that field, they run at the model's default effort. To keep running at the level you had, either set `output_config.effort` at the top level of the request or set the level again in a later message.